Halfway through an online booking, a tour guide named Rafael reaches a step he would rather complete himself than leave to his AI agent. He wonders what the agent can see during that step and after it.

Claude Duet, Anthropic's agent, lets a user take control of its cloud browser, complete a step, and hand the browser back. While Rafael is in control, Claude doesn't see the page or take screenshots.

That changes at the handback. Claude picks up where he left off, using a set of tools, including screenshots, that show it where things are and what to click next. It can therefore see what is on the page at that point, including anything left in a form. It can also use the account Rafael signed in to.